The text in a Claude stream sits two levels down, so Go code narrows the type twice before printing. With the Claude API Go SDK, the first question is whether the event is a content block delta, and the second is whether that event's delta is a piece of text. A type switch answers each one: the case `anthropic.ContentBlockDeltaEvent` for the event, then `anthropic.TextDelta` for its `Delta`. The printable string is `deltaVariant.Text`.

```go
stream := client.Messages.NewStreaming(ctx, params)
defer stream.Close()

for stream.Next() {
    event := stream.Current()
    switch eventVariant := event.AsAny().(type) {
    case anthropic.ContentBlockDeltaEvent:
        switch deltaVariant := eventVariant.Delta.AsAny().(type) {
        case anthropic.TextDelta:
            fmt.Print(deltaVariant.Text)
        }
    }
}
if err := stream.Err(); err != nil { log.Fatal(err) }
```